At a game studio, an engineer added an extra Compose file and a few mounts to self-hosted Claude Managed Agents, which triages bug reports from playtesters. He is moving from 0.15.0 to a newer release on Docker Compose and wants to carry those additions over unchanged.

They need editing first. For upgrades from 0.15.0 or earlier, the new release puts its Compose files in a `compose` directory, one level deeper, and the locations inside containers have moved too. Without updates, the server can't find his files. He makes these edits in the new `.env`, `compose.config.yaml` and Compose files:

| Item | Old | New |
| --- | --- | --- |
| Relative paths in his own Compose files | `./bin`, for example | `../bin` |
| Server service in his own Compose files | `cma-onprem` | `cma-server` |
| Container paths under `/etc` | `/etc/cma-onprem/` | `/etc/cma-server/` |
| Container paths under `/run` | `/run/cma-onprem/` | `/run/cma-server/` |